After changing how a grant-application reviewer saves its conversations, a nonprofit's developer tests the format by building the whole results page, clicking into transcripts and judging by eye whether they look right. He wants a direct answer about whether the files are shaped correctly.

The full report viewer for the claude-api skill's `/claude-api hillclimb` eval loop has a flag for this. It flags the common trace-format mistakes in a flow without rendering the report. A trace is the saved conversation for a case, and a flow's files live in `.claude/hillclimb/<flow>/`.

```bash
node <skill-dir>/shared/evals/report/build-report.mjs <flow> --check
```

`<skill-dir>` is the skill's base directory, and `bun` can replace `node`. The `--check` flag is a full-viewer feature. With only `build-report-lite.mjs` available, he opens a linked trace file and verifies that it is a JSON list of `{role, content}` turns.